Uber's Chief Technology Officer, Praveen Neppalli Naga, appeared on Office Hours with Boris Cherny, a claude.com interview series. According to that episode, Uber ships 65,000 diffs (code changes) a week, and an AI reviewer sees 90% of them. Naga told Cherny how the company got there: it started with a few small experiments, had its best engineers coach others, and matched each task to the right Claude model.